**Q: Our stack is on Google Cloud. Is Claude's screen-and-mouse tool limited to Anthropic's own API, or would we have it there too?**

You have it on Google Cloud. The computer use tool is listed as stable on Claude Models on Google Cloud in both forms, Anthropic managed and Google managed. It has the same stable status on the Claude API, Amazon Bedrock (including bedrock-runtime), Claude Platform on AWS and Microsoft Foundry. Platform status is separate from the question of which tool version your model takes. Claude Sonnet 4.6, for example, supports computer use only through `computer_20251124`, which requires a beta header. Confirm that your model and platform combination supports `computer_toolset_20260801` before you build on that toolset.